# How to show users why Claude Code refused to start (TypeScript Agent SDK)

An application built on the TypeScript Agent SDK can name the cause of a failed launch and offer the fix instead of a retry button. The field for this is `startup_failure_reason`, typed `SDKStartupFailureReason` and available from Agent SDK v0.3.274.

**1. Turn on full reporting.** Set `CLAUDE_CODE_STARTUP_FAILURE_RESULTS` to `1` in the `env` option so that every reason value produces a result. With the variable unset, only some values do, and you have to check stderr and the exit code to detect a startup failure.

**2. Look for the field.** On a known startup failure, Claude Code writes an `error_during_execution` result before it exits and sets the reason there.

```typescript
import { query } from "@anthropic-ai/claude-agent-sdk";

for await (const message of query({
  prompt: "Hello",
  options: {
    env: { ...process.env, CLAUDE_CODE_STARTUP_FAILURE_RESULTS: "1" },
  },
})) {
  if ("startup_failure_reason" in message) {
    console.error(message.startup_failure_reason, message.errors);
  }
}
```

**3. Display the message.** The result's `errors` array holds the failure text.

**4. Handle the other fields defensively.** This result carries zeroed totals. `queued_turn_count`, the count of waiting messages sent with `origin: { kind: "human" }`, is omitted from the final result after a fatal startup error or a crash.

**5. Map reasons to fixes.** Take `config_file_invalid`, which needs TypeScript Agent SDK v0.3.318 or later and Claude Code v2.1.318 or later. It means `~/.claude.json` isn't valid JSON. Claude Code doesn't modify the file, so each new attempt fails identically until someone repairs it, and the right prompt for the user is to fix that file.